A real-estate site generates listing descriptions with the Claude API. To hold costs down, the developer includes just two sample listings in the prompt. Apartments come out well, but farmhouses and storefronts miss the house style.

Prompt caching, which reuses a processed prompt prefix across requests, suits detailed instruction sets: extensive instructions, procedures, and examples that shape Claude's responses. Developers often stop at an example or two. With caching, including 20+ diverse examples of high-quality answers can give even better performance.

The developer can gather strong listings across many property types and place them with the writing rules at the start of the prompt. In the Messages API, `cache_control` goes on the last block of that fixed material, and each property's details come after it. The examples must be sent identically each time for a cache hit.